**Q: How do I get a multi-line prompt into a Claude Code link? And is there a cap on how long it can be?**

Put the prompt in the `q` parameter of the deep link, the `claude-cli://open` URL that launches Claude Code. Whatever `q` holds is pre-filled in the prompt box. Three rules apply to the value: it must be URL-encoded, line breaks are written as `%0A`, and the maximum is 5,000 characters. To produce the encoded text, run your prompt through `encodeURIComponent` in a browser console or use any URL encoder.

```text
claude-cli://open?q=Run%20the%20tests.%0ASummarize%20any%20failures.
```

That link fills the box with two lines, "Run the tests." and then "Summarize any failures." Claude Code waits for you to press Enter before sending them.